Every day an independent insurance broker loses his first hour opening app after app to work out what matters. Then alerts interrupt him until evening. He would like one summary early on and quiet afterward unless something truly calls for him.

Anthropic describes that daily rhythm for Claude Duet, its proactive agent app designed around Claude Opus 5.5. Each morning Claude Duet sends a short brief on the most important items across the user's connected apps. Through the rest of the day it keeps tabs on those apps and messages the user only when something needs their attention. The monitoring is periodic: Claude Duet checks connected accounts every few hours, because, Anthropic explains, checking nonstop would use up a plan's limits much faster. The brief covers the apps that the broker has connected.